**Tool policy for administrator-added connectors**

**Tool policy** lets a Claude for Government administrator switch individual tools on or off for each connector the administrator adds. A tool switched on needs approval each time Claude uses it, and no lasting approval is offered. A tool switched off is blocked. In both states, users' own controls for the tool are locked. One exception applies: a tool with the **Widget tool** badge counts as not listed while it is on.